Retry logic for signing out Claude Enterprise members through the Admin API's beta endpoint, `POST /v1/organizations/users/{user_id}/sign_out`, has two cases to handle. In the first, a needed service is briefly unavailable. Nothing that was ended comes back, so another request finishes the remainder; this case arrives as 503. In the second, the organization has exceeded the rate limit common to Admin API endpoints, which applies because sign-out has no limit of its own. Read the `retry-after` header to learn when to try again; this case arrives as 429.